**Whiteboarding a webhook-triggered worker: what happens, in order?**

*I'm presenting our Claude Managed Agents self-hosted design on Friday. My draft says one webhook delivery equals exactly one session run. Accurate?*

Redraw that box. The `session.status_run_started` event is a signal to start the worker, and what follows is a loop over the environment's work queue:

1. The event arrives at your handler.
2. The handler drains the queue, claiming work items.
3. Every claimed item goes to the SDK's item method: `handle_item()` in Python, `handleItem()` in TypeScript, or `HandleItem()` in Go.

Each item the handler claims during the drain is handed off, so the design shouldn't assume one item per delivery. The pattern saves you an idle poller but requires an endpoint that Anthropic can reach. These prebuilt self-hosted workers are a beta feature, and the `ant` CLI can't be triggered by webhooks.